**Q: I thought `/simplify` and `/verify` were just other names for `/code-review` in Claude Code. Aren't they all reviews?**

They're neighboring commands with different jobs. The alias of `/code-review` is `/review`.

- `/code-review` looks for correctness bugs in your branch's changes and reports them. Add `--fix` to have Claude apply the findings as part of the review.
- `/simplify` reviews for cleanup only, and it applies its fixes.
- `/verify` runs your app to confirm that a change works.

Choose by the question you have. For tidier code, use `/simplify`, and expect edits to your files. To see whether the change works in the running app, use `/verify`. Because `/simplify` is limited to cleanup, run `/code-review` when you're hunting for bugs.